During a design review, Samir asks an awkward question about the automated approval check guarding his company's production releases: if the check crashes or never starts, does the release slip through?

It doesn't when Claude Code is configured to fail closed. The production job runs with `--permission-mode dontAsk`, and `release` is left off its allowlist:

```bash
--allowedTools "mcp__deploy-prod__status,mcp__deploy-prod__rollback"
--permission-mode dontAsk
```

In `dontAsk` mode, calls that would otherwise prompt are denied, but a call approved by a `PreToolUse` hook still runs. With `release` unlisted, the hook's allow becomes the only path to a production release. If the hook fails to run, no allow arrives and the release is denied.

Samir also wonders why `rollback` stays on the list. It remains because rolling back is a runbook that was approved in advance.